**When I say yes to a `sandbox.filesystem.ask` prompt in Claude Code, exactly what access am I granting?**

That depends on which settings hold the entry. (`ask` lists paths awaiting your approval for sandboxed commands and requires Claude Code v2.1.354 or later.)

For an entry in user settings, managed settings or `--settings`, your approval gives sandboxed commands reads, plus writes in the same way as `sandbox.filesystem.allowWrite`. For an entry in project or local settings, approval only restores the access that commands would have had without the entry.

In either case, explicit denials win. Anything blocked by `denyRead` or `denyWrite` entries, or by `Read` and `Edit` deny rules, remains blocked after you approve.